Once estimates in a financial model have been revised, the valuation is recalculated from them. Three methods are shown: discounted cash flow (DCF) fair value, P/E worked out as NTM EPS × target multiple, and EV/EBITDA worked out as NTM EBITDA × target multiple, with NTM meaning next twelve months. The price target forms a fourth row, and each row carries a prior value, an updated value and the change. This table belongs to the Valuation Impact step of model-update, a skill in Anthropic's GitHub repository anthropics/financial-services.